Printing the organization's ID and name is a simple first call for a new Claude Admin API script in Python. The script builds a client with no arguments and asks for the organization that its credential belongs to. Authentication comes from the environment: a Console Admin API key (prefix `sk-ant-admin...`) set in `ANTHROPIC_API_KEY` is picked up by the SDK's default client. The two lines that matter are `anthropic.Anthropic()` and `client.organization.retrieve()`.

```python
client = anthropic.Anthropic()
organization = client.organization.retrieve()

print(f"{organization.id}: {organization.name}")
```